A small studio's game-dialogue tool keeps hitting rate limits. Its biggest customer has a far higher usage tier, so the studio hopes that charging requests to that customer's account will borrow the customer's headroom.

It won't. Linked billing, the beta Claude Platform OAuth feature for billing Claude API requests to a customer's organization, changes who pays and leaves the place of execution alone. Those requests continue to run in the organization that owns the app. The studio's rate limits, usage tier, model access, and service tier govern them, and so do the studio's data retention and encryption keys. Capacity planning should therefore count customer-billed traffic against the studio's own rate limits. Likewise, the models the tool can use for that customer are determined by the studio's model access.